The marketing and finance staff at Kenji's company use Claude Code, but none of them has a GitHub or GitLab login. He had planned to request accounts for all forty people just so they could get the company's plugins.

Claude Code offers three routes for users with no git-host account:

1. **Entry sources that need no git account.** The plugin marketplace's entries point at an `archive` (a zip downloaded over HTTPS) or a public git repository. An entry pointing at a private `github` repository still fails at install.
2. **A pre-populated plugins directory**, the same approach used to seed containers and CI.
3. **claude.ai organization settings.** On a Team or Enterprise plan, organization sync reads the repository through the organization's GitHub or GitLab connection, so users' git credentials aren't involved.